**Q: Automatic Claude reviews have stopped on some of our pull requests. The check title is "Code review not run: no policy rule uses it". Which policy does it mean, and how do we get reviews back?**

It means your repository's Claude Approvals policy. When the **Claude Code Review** check shows **Code review not run: no policy rule uses it**, the repository has a Claude Approvals policy file, and that policy asks for no review on this pull request. The automatic review therefore didn't run.

For a review on this one pull request, comment `@claude review` on it. To restore automatic reviews, name Code Review in a policy rule that meets two conditions: it has a `verdict`, and it matches the files the pull request changes.